Three kinds of request are named as triggers for one brand analytics plugin in the Claude marketplace: share of voice, competitive benchmarking and AI search insights. Within those requests, the specific items of interest are citations, brand mentions and market share. A user asking Claude for a brand's share of voice would therefore be making a matching request. The plugin whose listing says it should be invoked in these cases is the Conductor MCP server.